Agreeing on who owns what helps an enterprise agent reach production. The test set and the experts' review time can be assigned to the business, while access and retention go to security and data governance. MCP servers, through which the agent reaches each system, stay with that system's owners along with the capacity behind them. That leaves the evaluation harness and observability platform to the agent's builders. Anthropic proposes this division in "Don't let infrastructure slow down your agent build."